**Confirming that a runner reaches the proxy and that other paths are closed**

A self-hosted Claude Code runner under its egress rule should get an answer from the self-hosted Agent Proxy (public beta), while DNS, outside hosts, cloud metadata, and similar paths stay closed. You confirm that state on a disposable container or VM built from the runner image with the same rule applied. Open a shell of your own on that machine, act as the user that the runner runs as, and do not test from inside a session. The tool for the job is the egress check script, saved as `egress-check.sh`.